**Which dependencies does the 1.x Claude SDK upgrade touch?**

The environment side of moving the `anthropic` Python SDK from 0.x to 1.x is bounded. It covers the Python 3.10+ floor, the lockfile, and the entries for `anthropic`, `httpx-aiohttp`, `httpx` and its fork `httpx2`. A team with many data models written against an older validation library version might expect a forced rewrite as well, but none is required. Both major versions of that library, Pydantic v1 and Pydantic v2, are still supported.